**gcloud application default credentials for the Messages API**

`gcloud auth application-default print-access-token` is the command that supplies the bearer token in both Google Cloud examples of the beta Create a Message endpoint (Messages API). The Anthropic-managed option on `claude.googleapis.com` and the Google-managed option on `aiplatform.googleapis.com` use an identical curl header, in which the shell inserts the command's output:

```bash
-H "Authorization: Bearer $(gcloud auth application-default print-access-token)" \
```